Parents sign up for a youth soccer league through a form with a comments box, and an agent on `claude-sonnet-5-5` sorts the entries. It can also remove teams from the schedule. What if a comment says to drop every team?

Hidden instructions in content that an agent reads are called prompt injection. Claude models in Claude Managed Agents (beta), `claude-sonnet-5-5` among them, are inherently resilient to it, but model behavior is not a security control. The deployment should limit the effect of an attempt that succeeds, much as with a ticket that tells an agent to cancel every open order. Three controls apply. Give the agent the smallest tool set. Keep untrusted input, here the comments, away from powerful tools such as team removal. Require approvals for risky actions. These lower the risk without removing it.